**Q: Each project tag key object has both `id` and `key`. Which one matches what I see in a project's tags?**

Match on `key`. In the Admin API for project tags, which is in beta for eligible Claude Enterprise organizations, each tag key is described by a `BetaProjectTagKey` object. Its `key` field is the key's name, as it appears in a project's `tags`. The `id` field is the ID of the tag key and carries the prefix `tkey_`. A third field, `type`, names the object type and is always `project_tag_key`. You get these objects in the `data` array returned by List Project Tag Keys, `GET /v1/organizations/apps/project_tag_keys`.